A connect token for a Claude Enterprise MCP tunnel becomes an impersonation risk when it's paired with a certificate for your tunnel domain. Under the "Your own server certificate" option, the tunnel trusts a certificate authority (CA) that you create. Anyone who holds a connect token and can get that CA to issue a certificate for the tunnel domain can impersonate your proxy (`mcp-proxy`). Dedicate the CA to the tunnel for that reason.